**Q: Two things. I can't find the Installation by plugin table in my group policy, and what happens if two of a user's groups disagree on a plugin's level?**

In the Enterprise Admin Console for Claude Desktop 3P, these tables appear under the permission policy's **Plugin marketplaces** only while **Also include the organization’s marketplaces** is selected. You get one table for each organization-wide marketplace that the policy doesn't list itself, so a marketplace copied into the policy has no table.

When a user's groups set different levels, the first of these applies: **Required**, **Added by default**, **Available**, **Not available**. For example, **Available** beats **Not available**. Update every device to Claude Desktop 20.3155.0 or later first, because earlier versions add no plugins from a marketplace with such a level.